A pull request for a knitting-pattern explainer replaces every removal of `X-Api-Key` with a removal of `Authorization`, as part of the move to Claude API version `2026-10-21`. One edited line has a comment saying it exists so that requests send only the authentication token.

That line should be deleted, not rewritten. The token travels in `Authorization`, so stripping that header would take the token off the request. The advice holds for the Python, TypeScript, Go, PHP, and Ruby Anthropic SDKs.

No stripping is needed any longer, because a client holds one credential. What remains is to make sure the credential is the token. With none passed in code and both `ANTHROPIC_API_KEY` and `ANTHROPIC_AUTH_TOKEN` set, the client uses the key. In the TypeScript SDK v1, passing the token settles it:

```typescript
const client = new Anthropic({ authToken });
```